**The `types` filter for rebuilding workflow run state**

`types` is the filter on a Claude Managed Agents (beta) request that lists a session's events. It takes one entry for each event type, and is written `types[]` in curl, `--type` in the CLI, and `Types` in C# and Go. Use it after a reconnect to rebuild the state of workflow runs, because a new stream connection delivers only events emitted after it opened and no endpoint lists runs. Pass each response's `next_page` as `page`, and repeat until `next_page` is `null` (`None` in Python) or missing.